**When Claude returns a comma-separated list of document numbers for re-ranking, do I have to worry about spaces after the commas?**

Expect both styles and strip the whitespace. In the recorded Level 3 run of the Claude Cookbook's "Retrieval augmented generation" guide (July 2024; Claude 3 Haiku generating, Claude 3.5 Sonnet judging), the re-ranker sometimes answered without spaces, as in "0,2,7", and sometimes with them, as in "0, 4, 7". The Python parser in the guide's `rerank_results` function accepted both, because it splits the string on commas and trims each piece before converting it to an integer:

```python
relevant_indices = []
for idx in indices_str.split(","):
    try:
        relevant_indices.append(int(idx.strip()))
    except ValueError:
        continue  # Skip invalid indices
```

Here `indices_str` is the text that follows the opening `<relevant_indices>` tag in Claude's reply.